**Code review: a Python helper that labels Claude billing failures**

The pull request adds a function that turns error text into an alert. The Claude Console organization involved receives the monthly API credits included with a Claude Ultra plan.

```python
def describe(error_text: str) -> str:
    if "balance" in error_text and "too low" in error_text:
        return "Credits are gone. Overage will appear on the Ultra invoice."
    return "Unknown failure"
```

**Comment 1: the alert text is false.** Claude API usage is never charged to the Claude plan. An organization with nothing left has its API requests stopped until the next monthly credits land. Point the reader to the Console Billing page (`platform.claude.com/spending/billing`), where they can purchase credits or turn on auto-reload, which tops up the purchased balance.

**Comment 2: the condition merges two messages.** A Claude API request against an exhausted balance returns:

```text
Your credit balance is too low to access the Anthropic API. Please go to Plans & Billing to upgrade or purchase credits.
```

Claude Code prints different text when the organization holds only plan credits and the request falls outside their coverage, as a Claude Code session does:

```text
Credit balance too low · Add funds: https://platform.claude.com/spending/billing
```

The second message can appear while plan credits remain, so "Credits are gone" would mislead.

**Comment 3: document the assumption.** Spending the included credits does not stop every organization. One with purchased credits continues on them, and one invoiced through Anthropic sales is billed as usual for the extra usage.

**Suggested change:**

```python
def describe(error_text: str) -> str:
    if "too low to access the Anthropic API" in error_text:
        return "Balance exhausted. Purchase credits or enable auto-reload."
    if "Add funds:" in error_text:
        return "Plan credits don't cover this request."
    return "Unknown failure"
```